Quick setup with `/install-github-app` does not fit everyone who wants Claude Code in GitHub workflows. A repository admin may not run Claude Code on their machine, may have seen the command fail, or may prefer complete control over the workflow files. In any of those cases, the recommended route is manual setup of the Claude Code GitHub Action, in which the admin personally installs the app, adds the secret, and copies the workflow file.